Tomás, a mobile developer, wrote a cautious refactoring helper for Claude Code that was meant to ask before changing files. One afternoon it edited a dozen files without a single prompt.

```yaml
---
name: careful-refactorer
description: Refactors view code
permissionMode: default
---
```

This custom subagent's `permissionMode` was ignored because Tomás had switched his main conversation to `acceptEdits`. Whenever the main conversation is in `bypassPermissions`, `acceptEdits` or auto mode, Claude Code runs the subagent in that same mode and disregards the frontmatter value. To get prompts from the helper, Tomás puts the main conversation back in `default` (Manual mode), where the subagent's `default` setting applies.

The opposite surprise also happens: a subagent may ask for permission while the main conversation is in `bypassPermissions`. In that case, check whether its tool call is one of the actions that no mode auto-approves.